**Q:** Looking at the raw JSON from a Claude API Messages call, I can see a key called `secretProperty` that isn't documented. My Java `Message` object seems to drop it. Is it gone for good?

**A:** It's still reachable. With the Anthropic Java SDK, undocumented properties on a response are available from `_additionalProperties()`, which you call on the response object. You get back a `Map<String, JsonValue>` keyed by property name, so a normal map lookup finds your key:

```java
import com.anthropic.core.JsonValue;
import java.util.Map;

Map<String, JsonValue> extras = client.messages().create(params)._additionalProperties();
JsonValue secret = extras.get("secretProperty");
```

Each entry is a `JsonValue`, the SDK's type for a JSON value, rather than a typed Java field.